**Once a customer links their Claude organization, can we put other Claude traffic on their account, like our internal experiments?**

No. Linked billing (beta, for Claude Platform OAuth apps) allows an operator to bill a customer only for Claude usage that the customer and their users cause inside the operator's product. Your own internal experiments don't meet that description. Your product should also explain this to customers before they link, so they know what will be charged to their organization. Check each request's user profile ID as well: if a request names a different linked customer's profile, Anthropic bills that other organization and returns no error.